A Slack channel with no guests can still be subject to Claude Tag's guest restrictions. This can happen in two kinds of channel: those shared through Slack Connect and those shared across an Enterprise Grid. When looking into limits on Claude in such a channel through the Claude Tag API (beta, Claude Enterprise organizations only), check the setting labeled **How should Claude work in channels with guests** in claude.ai, which the API names `guest_policy`.